Seeing a Claude fast mode rate limit error the moment it occurs, so that the request can be resent without `speed: "fast"`, comes with an extra duty. The Anthropic SDK stops retrying overloaded errors and internal server errors too, and the application must resend after them on its own. Both effects come from giving the first fast request zero automatic retries, written in Python as `client.with_options(max_retries=0)`. The option being zeroed is `max_retries`.